Deploying Claude Tag, Claude's presence in Slack channels, is off the table for a Team-plan organization when the workspace in question may contain protected health information (PHI). The recommended PHI setup is a channel allowlist built from per-workspace and per-channel enable switches, and only Enterprise offers those. HIPAA can't be enabled on Team either. What Team does offer for keeping Claude Tag out of channels works by channel name: blocked channel patterns.